**Did Humach roll out Claude entirely on its own, without an outside firm?**

No. Humach, a customer experience solutions provider, partnered with Innovative Solutions, an Amazon Web Services (AWS) Premier Tier Services partner that specializes in AWS AI and machine learning services. Travis Rehl, CTO at Innovative Solutions, led the implementation of large language model (LLM) technology from Amazon Bedrock. Bedrock gave the project access to various LLMs, Claude among them, and the two companies chose Claude.